Getting the Claude Code CLI installed in a devcontainer is the job of a Dev Container Feature, named `claude-code`, that is kept on GitHub. Its home is the repository anthropics/devcontainer-features, whose README says that it contains Dev Container Features, "including one that installs the Claude Code CLI." For the concept of a Feature itself, that README links to https://containers.dev/implementors/features/.